**Q: I've worked with plenty of ARNs, so I took `resource_arn` in the `anthropic_beta_bedrock_agents` results to be the IAM role behind the agent. Is that it?**

No. In the items that the `anthropic_beta_bedrock_agents` data source returns, `resource_arn` is the ARN of the agent itself, not of an IAM role. The data source belongs to the Anthropic Terraform provider, which is in public beta.

Two other properties matter when you use the value. It never changes, so it stays the same as the agent gains new versions. It can also be null: an agent that was created without an ARN has a null `resource_arn`. Any expression that reads this attribute across `items` should handle the null case rather than assume every agent has a string there.